Three million input tokens and half a million output tokens cost $55 at Claude Fable 5's base rates of $10 and $50 per million. The same token counts cost $44 at $8 and $40 per million, on a model that also has 1M context, 128K max output, adaptive thinking that is always on and a default effort of `high`. Its reliable knowledge runs through June 2026, compared with January 2026 for Fable 5. That model is Claude Fable 5.2, the current Fable model, which users of the legacy Fable 5 should consider moving to.